Preserving exact wording has a price in context room on the Claude API. A turn that is resent verbatim after a summary occupies as much space as it did before, because it goes back to Claude at its full length. An application that holds on to six recent turns frees less room than the same application holding on to two. That trade-off governs how many turns to retain when using keep-tail compaction, the beta feature that summarizes older turns only.